`count_tokens` is the token-counting method on `client.beta().messages()` in the Anthropic Rust SDK. It accepts `MessageCountTokensParams`, sends the request to `POST /v1/messages/count_tokens`, and returns a `BetaMessageTokensCount` when awaited. It sits on the same beta messages resource as `create` and `create_stream`, which use the separate path `POST /v1/messages`.

```rust
// params is a MessageCountTokensParams
client.beta().messages().count_tokens(params).await // BetaMessageTokensCount
```